**Testing a telemetry destination from TypeScript**

An organization's telemetry destination can be put through a test by posting to the `/test` path beneath it: POST /v1/organizations/telemetry_destinations/{destination_id}/test. The reply has its own type, `TelemetryDestinationTestResponse`, rather than the `TelemetryDestination` type used for the destination itself. In the Anthropic TypeScript SDK, the destination's ID is all that needs to be passed to `client.organization.telemetryDestinations.test`.

```ts
const testResponse = await client.organization.telemetryDestinations.test(destinationID);
```